Claude Tag's Slack app can enter a public channel without a manual invite, though this route never works for a private channel. The self-join follows a specific trigger. Either the channel name fits an admin-defined auto-join pattern, or a member acts, by choosing a suggested-channel button or by approving a post Claude drafted for that channel in a direct message. The Slack scope that permits the Claude app to do this is `channels:join`.